Removal of Sealed Safety Data (prompts, responses, and model reasoning in Anthropic's encrypted format) from a Google Cloud Storage bucket takes two steps. An object is deleted after it is 28 days old, and permanent removal follows at least a day afterward. For a customer who uses such a bucket in their own cloud account with Anthropic's Enterprise Frontier Safeguards beta, the mechanism behind both steps is the bucket's own lifecycle rules.